An online course platform runs an agent that repairs broken exercise repositories. The developer wants Claude Sonnet 5.5 to do most of the work and call in Claude Opus 5.5 for a second opinion, and she asks what effort level produced such calls at all.

The advisor tool on Claude Platform supports this shape: the executor model can consult an advisor model. In Anthropic's check on 20 SWE-bench Pro coding problems, Claude Sonnet 5.5 at `xhigh` effort consulted a Claude Opus 5.5 advisor on 3 problems without the advisor tool documentation's suggested coding system prompt, and on 4 with it. Each time, the consults came on its attempts with the most turns. At its default, `high`, it consulted on none.

She can test `xhigh` with the suggested prompt and log consults against turn counts. The check ran one attempt per problem, so her own sample matters.